**Logs and recorded runs as Claude API latency measurements**

Logs and recorded runs are two of the measurement routes for latency changes on the Claude API. The logs are the route for any change that acts on the shape of traffic. A count on recorded runs is the route for a limit. They sit beside two other routes, running the project's whole eval and timing one request shape, and the cheapest route able to see the change is the one to pick.